Add Federation Rule Workspace is a beta organization endpoint of the Claude API that adds a workspace to a federation rule. Its method and path are:

```
POST /v1/organizations/federation_rules/{federation_rule_id}/workspaces
```

The `{federation_rule_id}` segment identifies the rule. A caller must present an OAuth access token with the `org:admin` scope, because Admin API keys are not accepted on this endpoint.